An IT administrator at a veterinary clinic group wants to check, day by day, how many colleagues have taken up the merged chat and Cowork setup on their Claude Team plan. So far she has been polling people in a group message.

The analytics dashboard gives her the figure directly. The new unified Claude experience, which joins chat and Cowork on web, desktop, and mobile, has a dashboard page of its own named Chat and Cowork unified. It sits under Apps and shows daily active users. Admins who can view analytics will find it there, so she needs that access. When reading the most recent days, she should allow for a delay, since new activity can take up to two days to show up.